**Q: Quick way to test whether a server supports the key exchange that Claude Desktop needs for SSH remote sessions?**

The key exchange is `ecdh-sha2-nistp521`. Run this in a terminal on a user's device, replacing `<host>` with the name of the host or the jump host:

```
ssh -S none -o KexAlgorithms=ecdh-sha2-nistp521 <host>
```

If the server's port isn't 22, add `-p <port>`:

```
ssh -S none -o KexAlgorithms=ecdh-sha2-nistp521 -p <port> <host>
```

The message `no matching key exchange method found` means that the server doesn't offer it. In that case, add `ecdh-sha2-nistp521` to the server's `KexAlgorithms` setting and reload the SSH server. Test the session's host and any jump host separately, since both must offer this key exchange.